A university teaching assistant has cloned an example project to show students how an AI model can navigate websites. Before class she wants to check that the code still works on her laptop, and she needs to know what to install first.

The project is the Browser Use Demo in Anthropic's claude-quickstarts GitHub repository, a reference implementation for browser automation with Claude using Playwright. It ships with a test suite written for pytest, the Python test runner, kept in `browser-use-demo/tests/`. The tests have their own dependencies, and the test README gives two ways to install them:

```bash
# Install test dependencies
pip install -r test-requirements.txt

# Or install with extras
pip install -e ".[test]"
```

The first command reads a requirements file, and the second installs the project with its `test` extras. She needs only one of the two.